**Q: I'm pretty new to Zoom Events and want to set up a channel of on-demand videos. I've got my event ID ready, so I just create the channel under the event, yes?**

Not quite: you need a hub ID. In the Zoom Events API, Video On-Demand (VOD) channels sit under a hub rather than under an event, so the path contains `{hubId}` and no `{eventId}`:

```
GET  /zoom_events/hubs/{hubId}/vod_channels
POST /zoom_events/hubs/{hubId}/vod_channels
```

The POST request creates a VOD channel, and its operation ID is `createVodChannel`. The GET request lists the hub's channels, with the operation ID `getVODChannels`. Both paths are relative to `https://api.zoom.us/v2`, according to the Events reference in the Zoom plugin, a partner-built Claude plugin in Anthropic's knowledge-work-plugins repository.